# Worked example: one Claude Tag agent, two differently configured channels

An Owner wants Claude Tag to help in two Slack channels, `#platform-eng` and `#support`. The teams share some members but need different setups.

**Step 1: Choose the unit of configuration.** Claude Tag has no per-user customization. It is configured per scope, which is a channel, a workspace, or the whole organization. The Owner therefore treats each channel as its own scope, and a person who belongs to both channels meets a differently configured Claude in each.

**Step 2: Pick the model.** The Model setting decides which Claude model handles sessions in a scope. The two channels don't have to match, so the Owner chooses one for each.

**Step 3: Pick the environment.** The Environment setting decides which cloud environment a scope's sessions run in. The Owner sets the environment that suits engineering work on `#platform-eng`.

**Step 4: Pre-approve a routine action.** Engineers report that Claude's permission checker keeps flagging an action the team is comfortable with. The Owner adds an auto mode allow rule on `#platform-eng`. Such a rule pre-approves, for that scope's sessions, an action the checker would otherwise flag or stop. No such rule is added to `#support`.

**Step 5: Connect an internal tool.** The engineers run their own MCP server, and it doesn't appear in the **Add a connector** list. That isn't a blocker, because Claude Tag can be given access to a tool outside the list, a custom MCP server included.

Most of these controls need the Owner role or, on the Enterprise plan, the **Claude Tag Admin** permission.